**The three key elements of a prompt example**

An example in a prompt for Claude is a sample input paired with an ideal response, and it has three key elements. The first is a clear introduction, such as "Here is an example input with an ideal response". The second is XML tags for structure, such as `<sample_input>` and `<ideal_output>`. The third is concrete content that demonstrates the desired behavior. All three appear in this example for tweet sentiment classification:

```
Here is an example input with an ideal response
<sample_input>
Great game tonight!
</sample_input>
<ideal_output>
Positive
</ideal_output>
```